# Handoff Memo: Finishing the Claude Tracing Rollout

**Where things stand.** Our services call the Claude API, and OpenTelemetry SDK tracing is live in those that use the Anthropic SDK. Claude Platform has a second kind, API tracing, which is still off. Either kind works alone. With both enabled, a request's SDK spans and API spans (a span is one step in a trace) share one trace, and we get everything that either kind records.

**What remains.** An admin adds a destination, using the Claude Console or the Admin API. The Admin permission is required for API tracing and for the combined setup. Once the destination exists alongside our SDK setup in code, coverage extends to any client, including the script that uses the OpenAI SDK.

**What the traces are for.**
- On-call engineers debug failed or slow requests.
- The platform group tracks token spend and latency.
- The quality group builds evals from real traffic.
- Product teams see each Claude request inside our application's traces, linked to the user or feature behind it.

**Models.** Any model we adopt should be among those that OpenTelemetry tracing supports. The IDs with a 4 version are `claude-opus-4-8`, `claude-opus-4-7`, `claude-opus-4-6`, `claude-sonnet-4-6`, `claude-opus-4-5-20251101`, and `claude-haiku-4-5-20251001`. The IDs with a 5 version are `claude-opus-5`, `claude-opus-5-5`, `claude-opus-5-6`, `claude-sonnet-5`, `claude-sonnet-5-5`, `claude-sonnet-5-6`, `claude-haiku-5-5`, `claude-fable-5`, `claude-fable-5-1`, `claude-fable-5-2`, `claude-mythos-5`, `claude-mythos-5-1`, and `claude-mythos-5-2`. The model `claude-mythos-preview` is supported as well.

**Help with setup.** Claude Code can set up the feature from this prompt:

```text
Set up OpenTelemetry tracing with the Claude API and Anthropic SDK
```